# From image to first issue: the later stages of deploying the Long-Horizon Coding Agent demo

Part 5 of LEARNINGS.md in anthropics/riv2025-long-horizon-coding-agent-demo is a checklist for deploying Anthropic's archived re:Invent 2025 demo to a new AWS account or GitHub repository. Once the infrastructure is deployed, four stages remain, in this order.

**Stage one: the Docker image.** The operator authenticates to ECR with `aws ecr get-login-password --region <REGION> | docker login ...`, builds with `docker build --platform linux/arm64 -t <ECR_URI>:latest .`, and uploads the result with `docker push <ECR_URI>:latest`. Here `<REGION>` is the target AWS region and `<ECR_URI>` is the ECR repository URI.

**Stage two: the AgentCore runtime.** Next comes `make update-runtime-env AWS_REGION=<REGION>`, with the region always stated on the command line. The operator follows it with `make get-runtime` and waits to see `"status": "READY"`.

**Stage three: the GitHub repository.** The target repository is created and receives every `.github/workflows/*.yml` file. Its secrets are `AWS_ACCESS_KEY_ID`, `AWS_SECRET_ACCESS_KEY`, `AWS_AGENTCORE_ROLE_ARN` and `GITHUB_TOKEN`, the last of which is usually auto-provided. Repository variables and labels are set in this stage as well.

**Stage four: the first run.** It begins with `make reset`, continues with a new issue on the target repository and a 🚀 reaction from an account named in the `AUTHORIZED_APPROVERS` variable, and ends with the workflow trigger:

```bash
gh workflow run "Agent Builder" --repo <GH_OWNER>/<GH_REPO> -f issue_number=<N>
```

In that command, `<GH_OWNER>/<GH_REPO>` is the target repository and `<N>` is the issue's number.